To get a Zoom Meeting SDK Web Component View app into a meeting, three things have to be in place: the Client ID/Secret of the Meeting SDK app, a backend-generated Meeting SDK signature/JWT, and the `meetingNumber` and password that identify the meeting. Flows in which a host starts the meeting add a ZAK credential when needed. This list is the credentials check in the preflight runbook of the Zoom plugin, a Claude plugin kept in Anthropic's knowledge-work-plugins GitHub repository.